Nobody at the bakery wholesaler deployed anything, yet Claude's calls to the delivery planning tool began failing this morning. Each attempt leaves the same line in the log.

The tool sits behind an MCP (Model Context Protocol) tunnel in Claude Enterprise, and the tunnel's proxy logs `tls handshake failed` for each request. That repetition means Anthropic rejects the certificate the proxy presents. Two causes lie in the server certificate itself.

One is expiry: the server certificate expired or didn't renew. The other applies when you supply your own server certificate and it misses a requirement. Check that certificate, then renew it with one that passes.

Two more causes produce the same line, so rule them out too: a certificate authority (CA) that isn't active on the tunnel, and an underscore in the route name. One such line during a reconnect is expected.